An administrator who wants to keep other accounts out of Claude Desktop may open the **Connection** page in the Enterprise Admin Console and see no block control under **Desktop sign-in**. That is expected for an organization that never enabled the block and has no saved list of allowed organizations. Such an organization uses tenant restrictions or the `forceLoginOrgUUID` device-management key instead. The two controls hidden in this case are the **Allowed organizations** row and the **Block other accounts after a member signs in** switch.